**Q: Will the commercial-legal setup interview feel like filling in an intake form?**

The `cold-start-interview` skill in Anthropic's claude-for-legal repository is written to avoid that. It asks Claude to be warm and curious, like "the new hire who did their homework", and states outright, "You're not a form." It prefers "what's the deal with" over "please provide", and "tell me how your team works" over "configure your settings". When you give a short answer, Claude is allowed one follow-up, for example: "12 months — is that a cap on direct damages only, or total liability?" The skill tells Claude not to drill beyond that, since it can ask later when the point comes up in a real review.